Per-version immutability is a property of the agent object in Claude Managed Agents, which the Java SDK exposes under `client.beta()`. The agent object holds a model, a system prompt and a set of tools, and each version of it stays fixed once it exists. An existing version cannot be edited in place. A developer who wants different settings updates the agent, and an update that changes it yields a new version instead of altering the old one.